**`DISABLE_ERROR_REPORTING` in Claude Code**

`DISABLE_ERROR_REPORTING=1` stops Claude Code from sending error reports, which are error messages and stack traces from Claude Code's own internals.

```bash
export DISABLE_ERROR_REPORTING=1
```

On the Claude API, these reports are on for Pro, Max and Ultra sign-ins running v2.1.198 or later, and off otherwise. They also require a direct connection to the Claude API and an organization with no zero data retention or HIPAA agreement. Unlike `DISABLE_TELEMETRY`, this variable does not disable feature-flag evaluation.